Before requesting access, an engineer at an airline's loyalty program lists four jobs for a new oversight tool: list Claude events, look at safety cases, open a message that was flagged, and pull the user roster. The access form asks which credential each job needs.

In the Compliance API, a credential's type and scopes determine what it reaches:

| Job | Credential |
| --- | --- |
| Activity Feed (`GET /v1/compliance/activities`) | Any key with the `read:compliance_activities` scope |
| Safety Case endpoints | Some Compliance Access Keys and Console Admin API keys |
| Reading a flagged message | An access token instead of a key |
| All remaining endpoints, including the user directory | A Compliance Access Key carrying the relevant scope |

The tool therefore holds at least two credentials, because no key reads a flagged message. A key that works on the Activity Feed is also not guaranteed to work on Safety Case endpoints, which accept only some keys.